A platform engineer wants a record of every unattended agent run: whether it finished, how many turns it took, what it cost and what it answered. His workaround is to scrape the printed text with regular expressions, and it breaks whenever the wording changes.

With the Python Claude Agent SDK he can read these values from the final `ResultMessage` in the `query()` stream. The Claude Cookbook recipe "Build a scheduled repository reviewer" copies six fields into its `RunOutcome` dataclass, here named `outcome`:

```python
case ResultMessage() as result:
    outcome.session_id = result.session_id
    outcome.subtype = result.subtype
    outcome.num_turns = result.num_turns
    outcome.total_cost_usd = result.total_cost_usd
    outcome.denials = len(result.permission_denials or [])
    if isinstance(result.structured_output, dict):
        outcome.payload = result.structured_output
```

The `or []` lets the denial count work when `permission_denials` is empty or `None`. `structured_output` holds the reply requested through `output_format`, and it becomes the payload only when it is a dict. Otherwise the payload stays at its default, an empty dict.